Before an offer holds, the candidate may need to pass a background check and satisfactory reference checks, though either line is removed when it does not apply. The offer also depends on verifying the candidate's legal right to work in the named country or jurisdiction and on the candidate executing the company's standard Confidentiality and Intellectual Property Agreement. These contingencies appear under the Conditions of Employment heading in the job-post-builder offer letter template from Anthropic's Small Business plugin.